A team lead wants proof that trimming an agent's conversation history is worth the engineering time, but nobody has measured what happens when nothing is trimmed.

The Claude Cookbook context engineering notebook (March 20, 2026) offers a pattern to copy: begin with a baseline. Before trying compaction (summarizing the conversation), tool-result clearing (dropping old tool output) or memory (notes in external storage), it ran its research agent with no context-management configuration. In its Python helper `run_research_session`, that means leaving `context_management`, `betas` and `memory_handler` at their default of `None`:

```python
baseline = run_research_session(RESEARCH_TASK, label="baseline", max_turns=12)
```

The notebook then read that single run in two ways. One lens asked what happens on a 1M-token window, as provided by Claude Sonnet 4.6 and Claude Opus 4.6. The other asked what would happen on a 200K window, where earlier models stop. The team lead can judge her own unmanaged run against both limits.